`adspirer-analytics-cross-channel` and `adspirer-analytics-platform-reports` are the two reporting skills in the Adspirer Marketing Analytics plugin for Claude. The first builds blended cross-platform ad reports, giving spend, clicks, conversions, CPA (cost per acquisition), ROAS (return on ad spend) and trends by channel. The second reports on a single ad platform in depth, at campaign, ad group, ad, keyword, search-term, audience or product level.